**When did Foundry support reach Anthropic's Python library?**

A team that wants Foundry support in its Python code needs the release that Anthropic published on 2025-11-18. On that date the anthropic-sdk-python library moved to 0.74.0, and the one feature it delivered was the Foundry SDK. If a project's dependency is pinned below 0.74.0, the Foundry SDK is absent, because that number marks the first release to include it.